**Q: I've evaluated a few integrations before, and I took the Justworks Official MCP Server to be read-only where deductions are concerned. Can it only list them?**

No, the tool names go beyond listing. The Justworks Official MCP Server, the Claude marketplace listing that connects a Justworks account to Claude, has five deduction tools (a tool is a named operation that the server offers):

- `create_deductions`
- `update_deductions`
- `cancel_deductions`
- `list_deductions`
- `list_deduction_types`

Two of them, `list_deductions` and `list_deduction_types`, are named for listing. The other three are named for changes: creating deductions, updating them and cancelling them. The listing's description also counts deduction information among the data that HR admins can access.